**Is it fair to say Super Teacher treats AI as a tool and not as the point of the company?**

Yes, that is how founder Tim Novikoff frames it in Anthropic's case study. He said, "Our goal with AI is the same as our goal with everything: serving children with high quality private tutoring at home, and differentiated instruction in the classroom." He followed that with, "AI is simply a tool to help us achieve this mission." The mission he names has two settings, home and school, and Super Teacher uses Claude to build the software and draft the lessons that serve both.